Unreal Engine Skills, a Claude Code plugin, lets users carry out a wide set of tasks in Unreal Editor. Its claude.com marketplace listing says users can spawn actors, edit blueprints, author materials and build UI widgets. They can also script Sequencer animations, configure Niagara VFX, set up Control Rigs, wire up Gameplay Ability System logic and run automation tests, among other operations.